Synthesis written by Claude and raw data returned by the tools are different kinds of content, and the S&P Global plugin's tear-sheet skill asks for that difference to be marked on the page. In its Sales / Business Development template, a briefing for a client meeting, the suggested questions for the rep are identified as synthesis rather than tool data. Claude is therefore instructed to put a clear label on section 7, Conversation Starters.